A marketing manager at a regional furniture retailer keeps the company's website content in Agility CMS. She wonders whether she could find an old article, write a new one and publish it from a conversation with Claude, and what access Claude would have if she did.

The Claude marketplace lists a plugin named Agility CMS for this kind of work. According to its listing, the plugin lets a user find, write, publish and model content in Agility CMS, build pages, and wire up front ends. It does this through the official Agility CMS MCP server, and it works with the user's own Agility account permissions. For the manager, that means the permissions in play are the ones on her Agility account. She adds the plugin from its marketplace page with the "Add to Claude" button.